A learner who wants material on avoiding hallucinations, or on building complex prompts for industry use cases, will find it late in Anthropic's course on prompting Claude with Amazon Bedrock. Avoiding Hallucinations is the eighth chapter, and Building Complex Prompts (Industry Use Cases) is the ninth. The Bedrock Edition of the Prompt Engineering Interactive Tutorial lists both under its Advanced heading.